**Q: Confused by naming: is `@beta_async_tool` in Python how I switch on Claude's "async tools"?**

No. The names overlap, but the two are unrelated. Python's `@beta_async_tool` and `AsyncAnthropic` concern async functions in your application code. The async tools feature of the Claude Messages API concerns what you put in the conversation: a slow tool's result is sent later, and Claude keeps working in the meantime.

To use that feature, declare the wait tool in `tools`:

```json
{ "type": "wait_20261101", "name": "wait" }
```

Then answer the slow call right away with a `tool_result` block whose `status` is `"running"`, and send a second `tool_result` for the same call when the outcome is ready. The tool's definition stays unchanged, and the feature needs no beta header of its own.